Mirela runs IT for an architecture firm that uses Claude Desktop on third-party (3P), the deployment that runs against the organization's configured inference provider. The architects want to ask quick questions about specification files, and Mirela wants those files left unedited.

Chat, the conversational surface for quick questions and drafting, fits this need. In a conversation inside a project, Claude can list and read files in folders added to the project in Claude Desktop, but it can't change them.

Mirela also wants to control which folders are readable. If she sets `allowedWorkspaceFolders`, that list also limits which of a project's folders Claude reads in Chat, so an architect can't widen Claude's view by adding a folder that the list doesn't allow.